Deciding which labeled files may be uploaded to Claude is separate from looking up a file's label afterward. The lookup uses the Compliance API, which shows the Microsoft Purview sensitivity labels that a file had when it was uploaded (beta for Claude Enterprise organizations). The decision to allow or deny an upload based on its sensitivity label is made with label checks in Inference hooks.